Suppose an application wants to stop resending its entire chat history to Claude on each turn. It can upload the history, system prompt and tools a single time, then send just the latest messages along with the prior response's `id`. The server keeps the earlier material briefly and rebuilds the complete conversation ahead of each model call. In the Claude Messages API, this beta capability is called a message thread.